**`always_ask` and risky actions with Managed Agents async tools**

`always_ask` belongs on the tool that performs a risky action. In Claude Managed Agents (beta, header `managed-agents-2026-04-01`) with async tools, where the agent calls tools from scripts, a custom tool that merely asks a person for approval doesn't stop the agent's other work. The approval therefore has to sit on the action itself. Setting `always_ask` on the acting tool is one way to do that. The other is to check the approval in your own code that performs the action.